`default_role` and `roles` work together in an `auth.issuers` entry, which describes an OpenID Connect issuer for a self-hosted Claude Managed Agents server, and at least one of the two has to be set. `roles` maps groups to roles, and `default_role` covers the caller whose groups match none of those mappings. It has no default value. Use `default_role` only when access is meant for everyone who can get a token for the entry's audience.